Windsor.ai for Social Media, a Claude marketplace connector for organic social accounts, can change those accounts as well as report on them. Its listing attaches a step to every such action: "Claude asks you to confirm each change before it runs." The changes covered include publishing posts, replying to comments and reviews, deleting published media and editing video details.